**Can view versus Can manage for Security posture**

*Difference between Can view and Can manage on the Security posture page? I need someone to attest but not be able to shut the page off.*

Choose **Can manage**. Both settings live in the **Security posture** row of a custom role's **Admin permissions** tab in claude.ai, and they allow the following:

| Setting | See | Attest | Clear an attestation | Turn off and on |
| --- | --- | --- | --- | --- |
| **Can manage** | Yes | Yes | Yes | No |
| **Can view** | Yes | No | No | No |

A member with **Can manage** can attest and can also clear attestations, yet has no ability to turn the page off or on. **Can view** stops at seeing the page.